**Citations in the Claude API: concepts**

An application built on a large language model often answers questions from documents that it has been given. Its users need some way to check those answers. The citations feature of the Claude API serves that need: when Claude answers a question about documents, it can attach detailed citations, and the people using the application can track and verify where each piece of information came from.

Citations work on all current Claude models. The Citations notebook in the Claude Cookbook demonstrates the feature in Python with `claude-sonnet-5-5`.

Three kinds of document can be cited, and the kind of document decides the format in which a citation describes its location:

| Document type | Citation format |
|---|---|
| Plain text document | char location |
| PDF document | page location |
| Custom content document | content block location |

The plain text case shows how the feature divides a document into citable pieces. The developer supplies raw text, as a single document or as several. That text is chunked into sentences automatically, so the developer does no splitting. The model then cites those sentences where they are appropriate.

The sentence is the lower bound for a plain text citation. With `claude-sonnet-5-5` or any other current Claude model, one citation may cover several sentences together, but no citation of a plain text document covers less than a sentence. A developer who sends a help article as plain text should therefore expect a cited passage to be one whole sentence or a group of sentences, never a lone phrase or word.